Niklas Gustavsson, Chief Architect and VP of Engineering at Spotify, is a molecular biologist by training. He told Boris Cherny in an Office Hours interview that his PhD studies brought a lot of genome sequencing data, then considered big data, so he felt he needed to improve his programming. What he intended as a sabbatical year became close to 30 years in the industry, primarily in backend distributed systems engineering. He joined Spotify in 2011 and said he has been there since.